**Customers typed different server addresses into their identity providers**

Mei is about to make her analytics connector's authorization server stricter about which server a token is for. In test logs, one customer's sign-in token lists several addresses and another holds something an administrator typed by hand.

Both are expected in Enterprise Managed Auth, the Claude Team and Enterprise feature that connects an organization's users to an MCP server without OAuth consent. When a customer's identity provider issues the identity assertion (the signed JWT that Claude presents), it can send the `resource` claim as an array or as a value the administrator entered. It can also omit the claim.

Since each value must fully match a `resource` that one of her MCP servers publishes, Mei does two things. She states her exact `resource` in her setup documentation, and she tells administrators before she starts checking the claim.